Context length will not decide between Voyage AI's current text embedding models, since each one accepts 32,000 tokens. A developer starting a new retrieval project with Claude who wants a latest-generation option from Voyage AI by MongoDB can pick from three general models (`voyage-4-large`, `voyage-4`, and `voyage-4-lite`), the code-focused `voyage-code-4`, or `voyage-4-nano`. The last is downloaded from Hugging Face and self-run, and the Atlas Embedding and Reranking API does not serve it.